**Q: Any way to see which Agent Skills VS Code has picked up? I made one called `roll-dice` and can't tell if GitHub Copilot knows about it.**

Type `/skills` in the Copilot Chat panel, after selecting **Agent** mode from the mode dropdown at the bottom of the panel. It lists the available Agent Skills, and `roll-dice` should be among them.

If it is missing, check where the file is saved. An Agent Skill is a folder containing a `SKILL.md` file, and VS Code looks for skills in `.agents/skills/` by default. Relative to your project root, the file should be at:

```
.agents/skills/roll-dice/SKILL.md
```

Once the skill appears in the list, try it with a matching request such as "Roll a d20".